**Finish setup** is the button that accompanies the **Approved** status on an Enterprise Frontier Safeguards (EFS, in beta) application page in Anthropic's Verification Portal. A company that applied from a software vendor's link and sees this pair can move on to the final stage and follow the path it needs. One path is the data retention exemption, available only if the vendor has Legacy zero data retention and has completed its own steps with Anthropic. The other is turning on EFS, which requests through the vendor get if the vendor supports it.